**Base IDs or inference profile IDs: which Bedrock listing gives which?**

Two kinds of Claude identifier exist on Amazon Bedrock, and each has its own listing. Inference profile IDs carry a prefix such as `global` or `us`, and `aws bedrock list-inference-profiles` prints them. Base model IDs have no prefix, and in most AWS regions a request that uses one alone fails with HTTP 400. For a full inventory of those base IDs from Python, create a Boto3 client for the `bedrock` service and call `list_foundation_models`.

```python
import boto3

bedrock = boto3.client(service_name="bedrock")
response = bedrock.list_foundation_models(byProvider="anthropic")
print([summary["modelId"] for summary in response["modelSummaries"]])
```